**Q: Why does the privacy-legal plugin treat sending an impact assessment to a regulator so differently from writing one for ourselves?**

The pia-generation skill in Anthropic's claude-for-legal repository regards producing an internal Privacy Impact Assessment as research and documentation. The consequential act, in its terms, is submitting a DPIA (the more formal impact assessment, with specific regulatory requirements) to a supervisory authority, or voluntarily disclosing one to a regulator in response to an inquiry. Its warning to non-lawyer users explains why: "the document becomes part of the supervisory record and any material omission or error becomes enforcement exposure." The skill therefore places a gate in front of submission. It also does not write a DPIA for a supervisory authority; its output is the internal assessment.